**Q: On my work laptop I click `/` in the Claude Code VS Code extension's prompt box and there's no "Report a problem" item, though my extension is up to date. Is my install broken?**

It may be working as intended. If your organization's policy turns product feedback off, the extension leaves **Report a problem** out of the command menu, the list that opens when you click `/`. You can check by typing `/bug` or `/feedback` in the prompt box: with feedback off, these commands display a notice that feedback is turned off and don't open the report. The other condition is the version, since reporting a problem from the extension requires Claude Code v2.1.229 or later.